**Requiring assignment in a tenant that uses both Claude Desktop and claude.ai**

In a tenant where people reach Microsoft 365 from claude.ai as well as through the remote connector in Claude Desktop on 3P, requiring assignment involves two Microsoft Entra apps rather than one. Requiring assignment means Entra accepts only administrator consent for an app's permissions and issues tokens only to assigned users. The administrator first applies it to the connector app, **M365 MCP Server for Claude**. Because the connector is also in use in claude.ai, the administrator then repeats it on the app named **M365 MCP Client for Claude**.